Prompt generator is the name Anthropic gave to a Developer Console tool that it released on May 10, 2024. Its job was to help a developer steer Claude toward writing a prompt: the developer had a specific task in mind, and the tool helped guide Claude to produce a high-quality prompt tailored to that task. The Developer Console was located at console.anthropic.com. Anthropic described the tool further in a blog post at anthropic.com/news/prompt-generator.